A roadmap toward production features such as subagents, vaults and memory was one of three outcomes promised to attendees of a workshop on Anthropic's Managed Agents platform. The other two, as the session's own description put it, were an agent that actually runs and a mental model of how the server-side loop works. That workshop, given at Code w/ Claude 2026 San Francisco, was "Ship your first Managed Agent."